**Does my .NET record need to inherit from some Anthropic base class before Claude will fill it in? And where in `MessageCreateParams` do I attach it?**

A plain class or record is enough, and it goes in the method's type argument. The Claude C# SDK exposes structured outputs (responses that follow a schema) through the generic `Create<T>()` overload. From `T`, the SDK derives a JSON schema, transforms it, and parses every text block of the response back into that type.

```csharp
using Anthropic;
using Anthropic.Models.Messages;
using Anthropic.Services;

var client = new AnthropicClient();

var response = await client.Messages.Create<BugReport>(new MessageCreateParams
{
    Model = Model.ClaudeOpus5_6,
    MaxTokens = 1024,
    Messages = [
        new UserMessageParam { Content = "Summarize: checkout crashes on submit, every time." }
    ],
});

public record BugReport
{
    public string Summary { get; set; } = "";
    public bool Reproducible { get; set; }
}
```